Tomás set up tracing in his app and sees his calls to Claude in the monitoring dashboard, but nothing about what happened on Anthropic's side. He keeps adjusting his exporter, with no effect.

The exporter is the wrong place to look. His own OpenTelemetry (OTel) exporter delivers Claude SDK spans, the timed steps recorded inside his process. Claude API spans never pass through that process. Anthropic delivers them straight to his observability backend through a destination.

A destination is the backend's OTLP (OpenTelemetry Protocol) HTTPS endpoint plus its auth header, registered once in the Console. Adding one requires the admin role in the Anthropic organization, so Tomás needs that role or an admin's help. API spans are available on the Claude API only. Both halves were in beta as of October 13, 2026, so span names and attributes can change between versions.